Slack is where a Claude Tag session starts, and the cloud is where some Cowork sessions run. Both kinds, together with sessions in the new projects experience, are retrieved from the remote session endpoints of Anthropic's Compliance API (beta for Claude Tag and the new projects experience). Code that parses their transcripts should not assume completeness or authorship: some messages Claude received are left out, and some `user` messages did not come from a human.